An operations director at a furniture wholesaler, Ingrid has a limited rollout budget of time and attention. She is deciding which of her staff should first try talking to an AI assistant about their customer database: the reps, the back-office team, or the two people who maintain the system.

For the Zoho CRM connector for Claude, the marketplace listing names three groups as its ideal users. The first is sales teams who want faster lookups and cleaner data. The second is sales operations teams running bulk updates. The third is CRM admins and developers who configure modules, fields, layouts, and automation. Ingrid's reps match the first description, her back-office team matches the second if it runs bulk updates, and her two system maintainers match the third.